When a shipment leaves the dock, a warehouse supervisor wants the matching to-do ticked off automatically. He worries that the update might wipe the description and owner, and he also asks what happens to duplicates he removes.

The asana-api skill's endpoint reference in anthropics/claude-tag-plugins addresses both for the Asana REST API. `PUT /tasks/{task_gid}` updates a task and replaces only the fields sent, so anything left out of the body stays as it was. Completing a task is one such update:

```
PUT /tasks/TASK_GID
{"data":{"completed":true}}
```

The notes and assignee are untouched because the body names only `completed`. For duplicates, `DELETE /tasks/{task_gid}` deletes the task by moving it to the trash.